**Q: I typed a long prompt in the Claude Code panel in VS Code and got "The connection to Claude Code ended. Your message may not have been processed. Send it again." Did it go through or not?**

The extension can't tell. The Claude Code VS Code extension passed your message to the underlying `claude` process, and the connection ended without any error before that process acknowledged or finished the message. Because the outcome is unknown, the extension asks you to resend it.

Before v2.1.336, the same situation produced this text:

```text
The connection to Claude Code ended before this message completed — it may not have been processed, so please send it again.
```